**Q: I've made a user profile from my Go service and now I need an enrollment link for it. Is there some `EnrollmentURLs.New` I'm missing?**

The method sits directly on the user profiles resource. In the Anthropic Go SDK, call the beta method `client.Beta.UserProfiles.NewEnrollmentURL`, passing a context, the ID of the user profile, and an `anthropic.BetaUserProfileNewEnrollmentURLParams` value. The SDK sends POST /v1/user_profiles/{user_profile_id}/enrollment_url, with `enrollment_url` in the singular. The result is not a bare string. You receive a `*anthropic.BetaUserProfileEnrollmentURL` and an `error`.

```go
enrollment, err := client.Beta.UserProfiles.NewEnrollmentURL(
	ctx,
	userProfileID,
	anthropic.BetaUserProfileNewEnrollmentURLParams{},
)
if err != nil {
	return err
}
_ = enrollment
```